# Worked Example: Preparing for an Appointment with Claude and HealthEx

Dana is a Claude Pro user in the United States with a checkup next week. She has already set up the HealthEx connector, a remote connector that securely gathers her health records from all her care providers into one place for Claude to use.

She opens with a focused request:

> Help me understand my most recent lab results.

Claude pulls only the data required for that question. The rest of her record is not accessed unless it bears on what she asked.

Next she wants the larger picture:

> Show me a summary of my health records.

More of her history is relevant to a summary, so more of it can be drawn on. She follows with two planning prompts:

> What questions should I ask my doctor at my next visit?

> What types of exercise would be best for me?

Dana also wonders whether a lab value means she should change a medication. That decision belongs with her physician. Claude with HealthEx is designed to help her understand and own her healthcare, and it is not meant to supply medical advice, a diagnosis, or a treatment recommendation. She adds the medication question to her appointment list.

After the chat ends, two protections apply. Because the conversation used the HealthEx integration, it is never used to train Anthropic's models. Claude's memory feature is also designed so that sensitive health data is not used in her future conversations, although her areas of concern are kept in mind to inform them.